# Worked example: removing the incidents channel from Claude Tag in two applies

A Claude Enterprise organization has retired its incidents channel in Slack and wants it out of Claude Tag. The channel is managed with Anthropic's Terraform provider, which calls the beta Claude Tag API. The organization doesn't use a restricted compliance configuration.

Deleting the resource block at once isn't the route, because the channel resource has deletion protection. The work is split across two runs of `terraform apply`.

**First apply.** The engineer edits the block to read:

```hcl
resource "anthropic_beta_claude_tag_slack_channel" "incidents" {
  slack = {
    workspace_id = "T01ABCD2EFG"
    channel_id   = "C0123456789"
  }

  deletion_protection = false

  settings = {
    enabled = false
  }
}
```

Two lines do the work. `deletion_protection = false` sits at the top level of the resource, beside `settings` and not inside it. `enabled = false` goes in `settings`, because the API usually refuses to remove a channel where Claude is on. Claude being on through an inherited value, such as the workspace's, counts as on.

**Between the applies.** The engineer opens the channel in claude.ai. Removal also deletes configuration that Terraform doesn't display, and the channel's list of plugins is one example. She then exports the transcripts that the team must keep, noting that they identify the channel by its agent ID.

**Second apply.** She deletes the resource block and runs `terraform apply` again, which destroys the resource and removes the channel from Claude Tag.